A hotel group's operations coordinator wants a single browser page packed with charts covering occupancy, bookings, cancellations and restaurant covers for every property. With so many graphs in one place, she asks whether each of them should still move into position when it is drawn.

For this case, the build-dashboard skill in Anthropic's data plugin, published in the knowledge-work-plugins repository, advises turning animations off. The skill builds self-contained interactive HTML dashboards, and its chart performance guidelines say to disable animations on dashboards with many charts. The setting goes in the options of Chart.js, the charting library those guidelines refer to:

```javascript
animation: false
```

The advice comes with a condition: it applies to dashboards with many charts, which describes her page. It is a performance measure, listed beside the skill's limits on how many points or categories a chart should hold.